`log_floor` is a small data helper in chartkit, the module used by the claude-tag-data-viz graphing skill. It gives a lower bound one decade down for a log-scaled axis. The helper exists because, on a log scale, bars whose value equals the axis minimum are drawn with zero height. The skill lists it with `zero_fill_days` and `rolling_mean` as helpers to use only when they fit.

```python
import chartkit as ck
ck.log_floor(values)
```